**Q: If engineers were already using Claude Code to draft circuit designs, why did Anthropic need a project with Diode Computers at all?**

Anthropic's December 12, 2025 article confirms that electrical engineers were already using Claude Code to auto-generate reference designs from unstructured documentation. These designs, which lay out a chip and the parts it needs, were written in Zener, Diode Computers' language for circuit board schematics, and were then reviewed. However, Anthropic said the environment was novel: it included domain-specific tooling and required deep subject matter expertise. That left room for improvement in two areas, namely Claude's agentic performance at generating reference designs and Claude's general understanding of this specific electrical engineering task.